**Once a ticket has gone to engineering, can support ever pull it back?**

Yes. The customer-escalation skill in Anthropic's customer-support plugin, which lives in the GitHub repository anthropics/knowledge-work-plugins, says "Not every escalation stays escalated." It calls stepping an issue back down de-escalation and names four situations that justify it. In the first, the root cause has been found and turns out to be something support can resolve. In the second, someone has found a workaround that unblocks the customer. The third is when the issue resolves itself, though the skill still wants the root cause documented in that case. The fourth is when new information changes the assessment of how severe the issue is.